# Writing the scheduled job that calls `refresh_connection()`

Anthropic's Python sample for Linked billing (Claude Platform OAuth, beta) provides `refresh_connection(connection_id, *, force=False)`, which returns a customer's current access token and its expiry in Unix seconds. It contacts `auth.claude.com` only when 600 seconds or less remain, or when you pass `force=True`. Run it for every customer more often than every 10 minutes so that a call always lands inside that margin.

The job sorts the failures. In this sketch, `store_later`, `flag_for_review` and `schedule_again` are your own functions:

```python
try:
    access_token, expires_at = refresh_connection(connection_id)
except RefreshOnHoldError as error:
    if error.new_tokens is not None:
        store_later(connection_id, error.new_tokens)  # write only
    else:
        flag_for_review(connection_id)  # never resend
except httpx2.HTTPStatusError:
    schedule_again(connection_id)  # after waiting or fixing the cause
```

1. **`RefreshOnHoldError` with `new_tokens` set.** The refresh worked, but all five `save_tokens()` attempts failed, with pauses of `2**attempt` seconds between them. The exception carries the tokens that you still have to store. Repeat the write, never the refresh.
2. **`RefreshOnHoldError` without them.** The refresh token must not be sent again, because that can end the customer's link. The handler exists to record the problem, not to try again. The stored `hold_reason` tells you more: `"invalid_grant"` is saved when the first response has `"error": "invalid_grant"`, and `"lost"` remains when the outcome is unknown. After a lost refresh, pausing your other customers' refreshes is also your job.
3. **`httpx2.HTTPStatusError`.** The server refused but kept the token valid, as with a `429`, another `4xx`, or a `503` refusal. The sample has already restored the original record and called `response.raise_for_status()`. Wait at least as long as `retry-after` says, or fix the cause, before the next attempt.